An agent that starts on Claude Haiku 4.5, continues on Claude Haiku 5.5 and later sends a hard turn to Claude Sonnet 5.5 keeps the previous model's reasoning at each handover. Claude Haiku 5.5 reads the `thinking` blocks of Claude Haiku 4.5, and Claude Sonnet 5.5 reads those of Claude Haiku 5.5. The other models that could take that hard turn and still read Claude Haiku 5.5's blocks are Claude Opus 5.5, Claude Opus 5.6, Claude Sonnet 5.6, Claude Fable 5.2 and Claude Mythos 5.2. Any model beyond these fails the Claude API's model check for such blocks.